**Reading token consumption with the legacy Usage and Cost API**

The Usage and Cost API is a legacy part of the Claude Admin API, supported for Claude Console organizations. New integrations should use the Usage and Cost Analytics API, which is in beta. The legacy API's usage endpoint, `/v1/organizations/usage_report/messages`, reports how many tokens an organization has consumed and can break that total down by model, workspace and service tier.

Four token categories are measured: uncached input, cached input, cache creation and output. The same endpoint also records the use of server-side tools, web search being one example.

Results arrive in time buckets, which are fixed intervals over which usage is summed. The `bucket_width` query parameter chooses the interval. A width of `1m` serves minute-level analysis, `1h` reveals daily patterns, and `1d` fits weekly or monthly reports.

A first request needs little more than a time range and a width. This cURL call returns seven days of daily usage, authenticating with an Admin API key stored in `ANTHROPIC_ADMIN_KEY`:

```bash
curl "https://api.anthropic.com/v1/organizations/usage_report/messages?\
starting_at=2025-01-08T00:00:00Z&\
ending_at=2025-01-15T00:00:00Z&\
bucket_width=1d" \
  -H "anthropic-version: 2026-10-21" \
  -H "x-api-key: $ANTHROPIC_ADMIN_KEY"
```

`starting_at` and `ending_at` mark the range, and all three settings travel in the query string. If the call becomes part of an integration, add a `User-Agent` header that names the application, in the style of `User-Agent: YourApp/1.0.0 (https://yourapp.com)`. Anthropic uses it to understand usage patterns.